**Do I need an Opus model for the bash tool, or would a Haiku or Sonnet model accept it?**

Opus isn't required. On Claude Platform, the bash tool (current version `bash_20250124`) lets Claude request shell commands that your application runs, and several model families support it. Supported models include:

- **Haiku:** `claude-haiku-5-5`, `claude-haiku-4-5-20251001`
- **Sonnet:** `claude-sonnet-5-6`, `claude-sonnet-5-5`, `claude-sonnet-5`, `claude-sonnet-4-6`
- **Opus:** `claude-opus-5-6`, `claude-opus-5-5`, `claude-opus-5`, `claude-opus-4-8`, `claude-opus-4-7`, `claude-opus-4-6`, `claude-opus-4-5-20251101`
- **Fable:** `claude-fable-5-2`, `claude-fable-5-1`, `claude-fable-5`
- **Mythos:** `claude-mythos-5-2`, `claude-mythos-5-1`, `claude-mythos-5`, `claude-mythos-preview`

Set `model` to one of these IDs and include `{"type": "bash_20250124", "name": "bash"}` in the request's `tools` list.